**Finding a Claude model's planned retirement date**

A developer who wants to know when a Claude model is due to leave service can call the Claude API's List Models endpoint, `GET /v1/models`, and read the date from that model's entry. The value is formatted as an RFC 3339 datetime, and it may change at any point before the model actually retires, so a stored copy can go stale. Models in the `active` lifecycle stage carry no date, and neither does a model with no retirement on the schedule; both show `null`. The field carrying this scheduled date is `retires_at`.